**Getting back to `high` after one quick answer**

A developer lowers Claude's effort to `low` for a quick question and wants the next, harder question handled at `high`. That return is not automatic, because a level that has started holds for later turns until another message changes it. Going back takes a second effort message, added while the first stays in place:

```json
{"role": "system", "content": [], "output_config": {"effort": "high"}}
```

The lasting behavior belongs to per-message effort, which is in beta on select models of the Claude API.